The hackathon is over, and Mei, who coordinated it for a university robotics club, wants to retire the area that she set up for the event in the club's Claude platform account. She is scripting her cleanup and needs the right call.

The beta organization API on the Claude platform calls such an area a Workspace, and the operation that she wants is Archive Workspace:

```
POST /v1/organizations/workspaces/{workspace_id}/archive
```

Two details decide whether her script works. The method is `POST`, and the path ends in `/archive` after the Workspace's ID. If Mei drops that suffix, she is left with `POST /v1/organizations/workspaces/{workspace_id}`, which is a different operation, Update Workspace. She substitutes the hackathon Workspace's ID for `{workspace_id}`, keeps `/archive` on the end and sends the request.